Professor Adeyemi has just received a long decision letter on a manuscript. His usual first step is to copy each reviewer point into a spreadsheet, which takes an evening and starts every revision he does.

A Claude skill, a set of written instructions Claude opens when a job matches it, can do this sorting. In Claude Academy's AI Fluency for Scientists (beta) course, the "reviewer comments" example tells Claude to split the letter into a table with one comment per row, word for word, numbered R1.1, R1.2 and so on. Comments asking for the same thing are grouped, each is marked as new analysis, a text change or a rebuttal, and an empty column is left for his response.

An AI is good at sorting long text, and keeping the comments word for word lets Professor Adeyemi check every row against the letter.